**Asked by a support-bot developer:** Users of our Claude Managed Agents bot sometimes get a 400 when they reply to an idle session. How can we detect that case before we let them type?

**Answer:** Look at why the session idled. The `session.status_idled` webhook payload is thin, and the session object has no `stop_reason` field, so neither one tells you. List the session's events, find the latest `session.status_idle` event, and read its `stop_reason`. The names differ slightly: the webhook type ends in `idled`, and the session event ends in `idle`.

When `stop_reason` is `budget_reached`, the session has paused at its budget. Any further `user.message` event returns a 400, and only changing or removing the budget resumes the session. Disable the reply box in that state until someone adjusts the budget.